An engineer on a retail app wants a one-line caption to appear the moment a seller uploads a product. He has read about designs in which a planning LLM hands work to several helper LLMs, and he wonders whether that would improve his captions.

That design is the orchestrator-workers pattern, and the Claude Cookbook's Python recipe of December 19, 2024 advises against it on two counts that both describe his feature. For simple tasks with a single, clear output, the added complexity isn't justified. For latency-critical applications, the multiple API calls add overhead: one call for the orchestrator and one more for every worker. The pattern is meant for complex tasks whose subtasks can't be predicted in advance, such as work needing several distinct perspectives. One caption delivered immediately doesn't qualify, so he should leave the pattern out.